**How to get started with the Tavily plugin for Claude Code**

The Tavily plugin, found in the Claude marketplace, brings real-time web intelligence into Claude Code through search, extraction, crawling and research skills that run on the Tavily CLI. It is aimed at building AI applications with live web data from Tavily's APIs. Setup has two prerequisites beyond the install itself.

1. **Get a key.** The plugin requires a Tavily API key, which comes from tavily.com.
2. **Install the plugin.**
3. **Authenticate.** After installing, authenticate with the Tavily CLI. This step comes before first use.
4. **Ask in plain language.** According to the plugin's listing, a request that Claude search the web causes it to use Tavily automatically. The listing suggests prompts such as these:
   - "search for the latest developments in quantum computing"
   - "extract the content from this URL"
   - "crawl the docs at docs.example.com and save them locally"
   - "map all the URLs on example.com"
5. **Or call a skill by name.** Each skill can also be used directly through one of five commands:

```
/tavily-search
/tavily-extract
/tavily-crawl
/tavily-map
/tavily-research
```

Steps 4 and 5 are two routes to the same set of skills. A natural-language prompt describes the job and leaves the choice of tool to Claude, whereas a command names the skill explicitly.